Pasting a complete email example into a settings file can stop a self-hosted Claude Managed Agents server from starting. The cause is a duplicate: the example brings its own `console` section, and the server refuses a file that has two. Search the file for `console` first, and if it is there, put `url` under it. For deployments on the quickstart's mock sign-in provider, the file to search is named `compose.config.oidc.yaml`.